# Error classes in the Anthropic Ruby SDK

The Anthropic Ruby SDK turns Claude API failures into classes of varying breadth, most of them in the `Anthropic::Errors` module.

Status classes each correspond to one HTTP status. Among client errors, 400 raises `BadRequestError`, 401 `AuthenticationError`, 403 `PermissionDeniedError`, 404 `NotFoundError`, 409 `ConflictError`, 413 `ContentTooLargeError`, 422 `UnprocessableEntityError` and 429 `RateLimitError`. On the server side, 504 raises `GatewayTimeoutError` and 529 raises `OverloadedError`, while `InternalServerError` rescues any 5xx.

Broader classes group failures by kind. `APIStatusError` rescues every error response and also an error event that arrives inside a stream. `APITimeoutError` means that the SDK stopped waiting. `APIConnectionError` includes that timeout along with every other connection failure, even a connection that drops in mid-stream. `APIError` rescues everything listed so far.

Narrower than a status is an error code, a value that names one cause of an error. Each code has its own class, such as `Anthropic::EnforcedSpendLimitReachedError` for the monthly spend cap, which sits outside the `Errors` module. Because a class also rescues its subclasses, `RateLimitError` would take this error if it came first. Clauses therefore run from narrow to broad:

```ruby
def guarded
  yield
rescue Anthropic::EnforcedSpendLimitReachedError
  warn "Spend cap reached"
rescue Anthropic::Errors::RateLimitError
  warn "Rate limited"
rescue Anthropic::Errors::APITimeoutError
  warn "Client timeout"
rescue Anthropic::Errors::APIConnectionError
  warn "Connection failed"
rescue Anthropic::Errors::APIError
  warn "Other error"
end
```

The Java and PHP SDKs follow the same ordering rule. There, `RateLimitException` also catches `EnforcedSpendLimitReachedException`, whose full names are `com.anthropic.models.EnforcedSpendLimitReachedException` in Java and `Anthropic\EnforcedSpendLimitReachedException` in PHP.

One Ruby detail affects comparisons: an error's `error_code` and `type` are symbols, so compare them with symbols and not with strings.